**Should my client treat a 503 from Get chat messages as fatal, or try again?**

Try again, with backoff between attempts. One cause of a 503 on the Claude Enterprise Compliance API is that it couldn't read the chat's tags, the user-set key and value pairs returned in the `tags` object. The request fails in that case.

List chats returns `tags` too, so it can fail for the same reason, and the effect is wider. If a single chat on a page has unreadable tags, the entire page of results fails, and you receive none of the other chats on it. Build the retry into your paging loop so that it repeats the failed page request before moving on.